Trying to change routing settings for an escape-room company's puzzle-reset assistant, a developer opens the Helm values and looks for a block named after the `mcp-proxy` container. He finds keys starting with `gateway.config` instead and wonders whether they control something else.

They configure the very container he is looking at. MCP tunnels on Claude Platform (research preview, access on request) link Claude to private MCP (Model Context Protocol) servers, and their routing component, the proxy, carries two names:

- `mcp-proxy` is the image name, the Compose service name and the Helm container name.
- `mcp-gateway` appears in the container-internal config path `/etc/mcp-gateway/config.yaml`, and the Helm values use the prefix `gateway.config.*`.

So he edits values under `gateway.config.*`, and when he inspects the running `mcp-proxy` container he looks for its configuration at `/etc/mcp-gateway/config.yaml`.